Tomasz wrote a Claude Code mod that adjusts a setting, added a log line to its hook, and now wonders why the line shows up at some moments and never at others.

A `settings.read` hook, the function a mod registers to intercept settings reads, fires in two situations. The first is when any mod calls `$.settings.read`. The second is when Claude Code itself reads settings: once when it merges the session's settings, which happens after the session's mods have loaded, and again whenever settings change or the set of loaded plugins changes.

The second situation depends on version. Claude Code v2.1.304 or later is required for the hook to run on Claude Code's own reads. Tomasz should also know that on a Team or Enterprise login or a managed machine, the built-in guard can skip the hook in a mod he installs or loads with `--plugin-dir`.